At a fast-moving design firm, the owner has become a bottleneck: designers finish useful Claude workflows and then wait days for him to sign off. He would rather let them share directly.

Setting Publishing to "Open" removes the wait. The option is in the "Policy" tab of Organization settings > Plugins & skills on Claude Team and Enterprise plans. Skills and plugins that users submit are then published to the organization library without review and are available to everyone in the organization to install. Users can't choose a different offering.

Enterprise plans add two exceptions. With Skill and plugin security scanning on, a new item isn't listed for others until it passes the scan, which usually takes a few minutes. Users whose custom role doesn't allow publishing to the whole organization still go through review.